**Comparison: two stalled Claude Managed Agents sessions that need opposite remedies**

A Claude Managed Agents session can stop advancing without having finished or terminated. Two such stalls look alike on a dashboard, since both arrive as a `session.status_idle` event, yet `user.interrupt` helps only one of them.

| | Spend cap hit | Self-hosted worker failed |
|---|---|---|
| `stop_reason.type` | `budget_reached` | `requires_action` |
| Confirming sign | A `session.usage` event with the final cost comes immediately before the idle | No call is pending an answer |
| Effect of `user.interrupt` | Accepted and ignored | Re-queues the work |
| What resumes it | Changing or removing the session's `budget` | Fixing the host, then interrupting |

**The budget pause.** The `budget` is the session's spend cap. Reaching it pauses the session without ending it, but no event of any type wakes it. The operator either changes the budget (typically by raising it), removes it, or treats the session as done. The cost needed for that decision is in the `session.usage` event that precedes the idle.

**The worker failure.** This case applies only to self-hosted sandboxes, where a worker host claims work items. To confirm it, search for an unanswered `agent.tool_use` or `agent.mcp_tool_use` evaluated as `ask`, or an unanswered `agent.custom_tool_use`. If one exists, the agent is simply waiting for the client's reply. If none exists, the worker failed its claimed item, most often through a memory-store mount error that only the worker host logs. Report the problem, repair the host, and only then send the interrupt, shown here with the TypeScript SDK's beta API:

```ts
await client.beta.sessions.events.send(session.id, {
  events: [{ type: 'user.interrupt' }],
})
```